A program manager at a nonprofit wants to review how Claude handled a grant-research thread in Slack so she can write tips for colleagues. Her admin ran the organization's usual data export, searched it, and found nothing from Slack. They suspect the export failed.

The export worked as designed. Claude Tag, which is Claude working in Slack, stores session transcripts (the record of a thread's, channel's, or direct message's work) and memory (the notes Claude saves), and neither is included in an organization's data exports. Running the export again won't add them.

The route to transcripts is the Compliance API. If the organization is on the Enterprise plan and has the Compliance API enabled, it can list Claude Tag sessions and read their transcripts through that API. Both conditions have to hold: the Enterprise plan and the API enabled.